**sec-default's pin: "a list, not a boundary"**

The README for Claude Code's `sec-default` mod calls its pin on ten code-loading variables, such as `LD_PRELOAD` and `NODE_OPTIONS`, "a list, not a boundary." A person's plugin can still start a process as the person by other roads, and other variables, `PATH` and the home variables among them, steer a child process too. What the pin does is keep the organization's hook commands and tools from being re-pointed by accident or by a careless plugin; it does not stop a hostile one.